**Seeing system prompts and offered tools in Claude Code traces**

A team reading Claude Code's OpenTelemetry traces may want to know which custom or appended system prompt a session used, and which tools the model was offered. Version 2.1.346, dated December 11, 2026, addressed both. Tool names offered to the model appear on trace spans through a change to `OTEL_LOG_TOOL_DETAILS`. System prompts stay off the spans unless you opt in, and the option, which covers terminal and SDK sessions, is `OTEL_LOG_SYSTEM_PROMPTS`.